A 200 response from the Claude API's beta endpoint `GET /v1/organizations/compliance_settings` can look like the JSON below. Here the Compliance API is enabled and Access Transparency is off. Both `state` and `access_transparency` are objects with a `type` key, not plain strings or booleans. The `access_transparency` field appears only when the request sends `anthropic-beta: efs-2026-10-01` and Access Transparency is available to the organization.

```json
{
  "state": {
    "type": "enabled"
  },
  "type": "compliance_settings",
  "access_transparency": {
    "type": "disabled"
  }
}
```